One conversation with Claude in an app or agent such as Cowork or Claude Code counts as one unit when a Claude Enterprise reviewer queries the Compliance API, and that unit is called a session. Suppose the user sends a prompt, Claude calls a tool, the tool returns a result and Claude replies. Those steps, kept in sequence with everything else of the same kinds from that conversation, form what the API calls the session's transcript.